Later turns of a conversation belong on whichever Claude model answered after a refusal, so the application has to record that model. In a retry loop that sends a request to `claude-haiku-5-5`, gets `stop_reason: "refusal"`, and then succeeds on `claude-sonnet-5-5`, printing the final model and stop reason yields `claude-sonnet-5-5 end_turn`. The value to save with the conversation is the first half of that line, which the Anthropic Python SDK exposes as `response.model`.